Running the same check over a long list of items is a many-piece job, as is cross-checking many sources or reviewing hundreds of documents. Claude Managed Agents handles these, and any job involving more than one agent, with dynamic workflows. The session must have a budget, since tokens are spent by each agent in a run, and the system prompt needs a line naming the kinds of tasks that warrant a workflow run. The config entry is `multiagent: {type: "multiagent_20261001", workflows: {type: "enabled"}}`.